Ines manages a community theater and asks Claude to "write something for the newsletter about our spring show." The draft is too long and aimed at critics, and it omits the ticket dates. She spends six more messages steering it, which eats into what her plan allows.

For writing assistance in the Claude apps, a thorough brief saves that effort. It should comprehensively cover three things: the requirements, the target audience and the key points. Supplying them together cuts down on corrections and makes efficient use of the plan's message allocation.

Her next request follows that shape: "Write 200 words in a warm tone for our email newsletter. The readers are local families who have attended before. Mention the show title, the three performance dates, the student discount and the call for volunteer ushers."